Fifty channel rules, up from 20, became the allowance for each workspace and for the organization-wide Slack page in the admin settings of Claude Tag. In Slack announcement channels, the kind in which only admins can post, Claude began joining without posting its intro message. Anthropic listed these two Claude Tag changes under version 2.1.293 of the Claude Code changelog.